The unprefixed ID `claude-opus-5-5` selects Claude Opus 5.5, a legacy Opus model, on these five platforms:

- Claude API
- Claude Models on Google Cloud (Google managed)
- Claude Models on Google Cloud (Anthropic managed)
- Microsoft Foundry
- Claude Platform on AWS

Amazon Bedrock is absent from the list because its IDs carry a prefix: `anthropic.claude-opus-5-5`, or `global.anthropic.claude-opus-5-5` for bedrock-runtime.